"I approved it, but I never saw a confirmation" describes normal behavior when a customer links a Claude organization to an app. The approval page on `auth.claude.com` has no confirmation screen, so the person lands directly in the developer's app again. In Linked billing (a Claude API beta), the click that triggers this return is **Link and authorize**, on the last screen of the approval.